**Q: How big is the sentry-autofix server, and what's in it?**

The host server in the sentry-autofix quickstart (in anthropics/claude-quickstarts, built on Claude Managed Agents) is about 600 lines of TypeScript. It has four parts:

- A webhook route that receives Sentry's deliveries.
- One `sessions.create` call per Sentry issue, which starts the Managed Agents session that works on the fix.
- A loop that answers the agent's one custom tool, `open_pull_request`, which the server handles with its own GitHub token.
- A Sentry OAuth login helper.

Reproducing the bug and fixing it happen inside the Managed Agents session that Anthropic runs, not in this server.